Getting key information, requirements or a structured summary out of an enterprise document is handled in the Glean plugin for Claude by an agent that reads and analyzes such documents, called doc-reader. Locating relevant information on a topic across documents, Slack, email and other sources of enterprise knowledge falls to a separate agent, enterprise-searcher.